# How to read a sandbox's network log in the OpenShell demo

These steps apply to the NVIDIA OpenShell demo in anthropics/claude-quickstarts, which runs each Claude Managed Agents session in its own sandbox. They assume `$session` holds the session ID.

**1. Find the sandbox and filter its log.** The demo's `on-work.sh` script uses the last 15 characters of the session ID for the sandbox's name and attaches the whole ID as a label, so select by label:

```sh
sandbox=$(openshell sandbox list --selector "session=$session" --names)
openshell logs "$sandbox" --source sandbox -n 500 | grep -E 'ALLOWED|DENIED' | grep -v SSH:
```

**2. Read the prefix.** A `NET:OPEN` line records the decision on a connection: which program, host, and port. An `HTTP:` line records the decision on a single request within a connection that was allowed.

**3. Interpret `http://` correctly.** OpenShell decrypts the sandbox's HTTPS requests to `api.anthropic.com` in order to read the method and path, then re-encrypts them for Anthropic, which means it sees the session token. It prints `http://` for such a request, although the connection to Anthropic remains TLS. `ant`, `curl`, and `git` accept OpenShell's certificate through `SSL_CERT_FILE` and equivalent settings that OpenShell puts in the sandbox.

**4. Skip the reload lines.** Ten seconds after each start, `DENIED api.anthropic.com:443 [reason:L7 tunnel closed ... because policy changed ...]` appears. It comes from OpenShell's settings reload and marks no refused request.

**5. Account for the gaps.** The gateway, the local service that creates sandboxes, holds the log in memory, 2,000 lines per sandbox. Restarting the gateway or deleting the sandbox erases it, and a stop loses the final half second. Filesystem denials never appear. OpenShell's logging docs describe durable export.